Authenticating an Electron desktop app with the Zoom Meeting SDK can be organized as work shared by two components: token creation happens on a backend, and token use happens in the Electron app, which hands the backend-generated Meeting SDK JWT (JSON Web Token) to the SDK. This division of responsibilities is the one described in the Authentication Pattern example of the partner-built Zoom plugin, found in Anthropic's knowledge-work-plugins repository on GitHub.